An agent that reconciles supplier invoices for a wholesaler runs for hours. Its developer wants stale lookups removed from the prompt and also wants Claude to keep notes, and wonders whether that takes two separate calls.

One Claude API request is enough. The memory tool, which lets Claude save notes to files, is listed in `tools` with type `memory_20250818` and name `memory`. Tool result clearing, a context editing strategy that removes old tool results, is listed under `context_management` as `clear_tool_uses_20250919`. Context editing is in beta, so the call uses the beta namespace and the `context-management-2025-06-27` beta. In the Python SDK:

```python
client = anthropic.Anthropic()

response = client.beta.messages.create(
    model="claude-opus-5-6",
    max_tokens=4096,
    messages=[{"role": "user", "content": "Reconcile this week's invoices."}],
    tools=[{"type": "memory_20250818", "name": "memory"}],
    betas=["context-management-2025-06-27"],
    context_management={"edits": [{"type": "clear_tool_uses_20250919"}]},
)
```

With no other options set, clearing begins past 100,000 input tokens and keeps the 3 most recent tool uses.